# Questions and Answers: Recognizing Hallucinations in Claude and Other AI Models

**What does "hallucination" mean for an AI model?**
It names an error in which the AI makes something up. The term applies to AI models in general, including Claude, the AI assistant made by Anthropic.

**Is that different from simply being wrong?**
It is often worse. A hallucinating AI appears very confident, and it may go further and try to persuade the user that its answer is correct.

**What do hallucinations look like in practice?**
They show up in many ways. An AI might cite a research paper that does not exist, invent statistics, or get facts wrong about real people or real events.

**Why don't people notice them?**
The wrong answer often looks exactly like it could be the right one, which makes hallucinations difficult to anticipate and difficult to catch. Their growing rarity adds to the difficulty, because people often don't bother to check the AI's work once errors become uncommon.

**How does Anthropic look for them in Claude?**
It regularly puts thousands of questions to Claude that are designed to trip it up. Some concern obscure facts, some concern niche topics, and some have "I don't know" as the truthful answer.

**What do those tests measure?**
They track how often Claude correctly says it is unsure, whether it fabricates citations or statistics, and how often it hedges appropriately versus stating something false with confidence. Anthropic uses the results to catch problems and to follow its progress.